Shortened session length, the maximum session setting for Claude Enterprise organizations and Console accounts, affects sessions that already exist when it is enabled. Those older than the selected duration expire immediately. Other active sessions expire no later than the selected duration. In both cases, users whose sessions expire are directed to sign in again. With 7 days selected, for example, a session that is 10 days old ends right away.